Employees and AI agents both need context to get work done, and in a company that context is spread across systems. One product in the Claude Marketplace says it supplies the context by linking company knowledge, people, decisions and workflows across those systems. That claim comes from the listing for Glean, a context platform for enterprise AI powered by Claude.